**Can I call Claude Desktop's Code tab from a shell script? I want something like `--print`, and I'd also like a job that repeats on a schedule.**

Scripting isn't available in the Code tab, because Desktop is interactive only. For scripts and automation, use the Claude Code CLI with `--print`, or use the Agent SDK.

The repeating job is a separate matter, since either product can handle it. Claude Desktop has scheduled tasks for recurring work. With the CLI, you arrange recurrence through cron jobs or CI pipelines. If your job must be invoked from a script, the CLI is the fit; if it only needs to recur, a Desktop scheduled task is an option.